**Q: Trying to trim our Claude API bill. If the response comes back with no thinking text in it, we don't pay for that thinking, correct?**

Incorrect: the charge stays the same. Thinking is the work that Claude does before it answers, and you are billed for all of it whichever `display` value you send. That includes `"omitted"`, the value that hides the thinking text. The `display` setting affects what you see, and Claude's full thinking is what you pay for. Hiding it does have one benefit, which is speed in a stream: with `"omitted"`, no thinking text is sent ahead of the streamed answer, so the answer can start sooner.